`web_search_20260318`, `web_search_20260209` and `web_search_20250305` are the `type` values of the web search tool on the Claude API. It is one of four server tools (tools that run on Anthropic's infrastructure) that work with no beta header. The other three are:

- Web fetch: `web_fetch_20260318`, `web_fetch_20260309`, `web_fetch_20260209`, `web_fetch_20250910`
- Code execution: `code_execution_20260521`, `code_execution_20260120`, `code_execution_20250825`
- Tool search: `tool_search_tool_regex_20251119`, `tool_search_tool_bm25_20251119`

Supported models differ by tool and by version.